To see how much cache writing came from misses (requests that re-processed already cached content), a Claude Code status line script can compare two numbers. Tokens written by those requests are in `prompt_cache.miss_recache_tokens`, and every token written to the cache this session is in `prompt_cache.cache_write_tokens`. The count of API requests recorded for the main conversation is `prompt_cache.requests`. Claude Code v2.1.251 or later provides all three.